**Q: A setup script might regenerate `CMA_STORE__CREDENTIALS_ENCRYPTION_KEY` on our self-hosted Claude Managed Agents host. How bad is it if the old value gets replaced?**

If that host holds your only copy, it's as bad as deleting the key: you lose the credentials that it encrypted. That variable is `store.credentials_encryption_key`, the 32 random bytes in base64 that encrypt stored credentials in the server's PostgreSQL database. Losing or overwriting the sole copy has the same result.

Keep another copy of the current value before the script runs, and stop the script from overwriting it. For a deliberate rotation, the environment-only `CMA_STORE__CREDENTIALS_ENCRYPTION_KEYS_RETIRING` holds earlier keys that the server can still decrypt with. That setting needs `store.credentials_encryption_key` to be set as well.